Thirty days and seven days are the two cutoffs that catch late money and stalled sales. A ledger invoice becomes a risk once it is past due by more than 30 days, and the entry must give customer, amount and days overdue. A HubSpot deal becomes a risk after 7 or more days without activity, or when its close date lies in the past and it remains open. Both checks belong to the risk-flagging step of the business-pulse skill in Anthropic's small-business plugin, published in anthropics/knowledge-work-plugins.